**Q: I found a file called CLA.md in the anthropics/claude-for-legal repo. What is it, and who is the other party?**

CLA.md in the GitHub repository anthropics/claude-for-legal holds the Individual Contributor License Agreement, version 2.2, for the Claude for Legal project. CLA stands for Contributor License Agreement. The other party is Anthropic, PBC, which owns and manages the project. Throughout the text, Anthropic, PBC is referred to by the defined term "Company", and Claude for Legal is referred to as the "Project". When a clause in v2.2 says that something is granted to or submitted to "the Company", it means Anthropic, PBC.